**I marked my system prompt for caching. Does that cover the chat history too?**

No, a breakpoint caches only the prefix up to that block. For a multi-turn conversation with explicit breakpoints in the Claude Messages API, use two markers: one on the system text block, one on the final content block of the final user message. Write that message's `content` as a list of text blocks. In the Python SDK:

```python
client = anthropic.Anthropic()

response = client.messages.create(
    model="claude-opus-5-6",
    max_tokens=1024,
    system=[
        {
            "type": "text",
            "text": "...long system prompt",
            "cache_control": {"type": "ephemeral"},
        }
    ],
    messages=[
        # ...earlier turns
        {
            "role": "user",
            "content": [
                {"type": "text", "text": "Good to know."},
                {
                    "type": "text",
                    "text": "Tell me more about Mars.",
                    "cache_control": {"type": "ephemeral"},
                },
            ],
        },
    ],
)
```

Mark the newest final block on each turn. Earlier ones aren't marked again, yet a request within 5 minutes still reads them from the cache.